Three tools can be removed from a Claude Managed Agents agent without repeating the toolset three times. If `bash`, `web_fetch` and `web_search` should all be unavailable, the developer writes one object per tool and collects them in a list: `[{ "name": "bash", "enabled": false }, { "name": "web_fetch", "enabled": false }, { "name": "web_search", "enabled": false }]`. That list is the value of `configs` in a single `agent_toolset_20260401` entry. Managed Agents is in beta, and its requests carry the header `anthropic-beta: managed-agents-2026-04-01`.